**I'm building my own channel for Claude Code and it isn't on the approved allowlist. I added the dev flag to my `claude -p` test script and nothing happens. What am I missing?**

The `-p` is the cause. `--dangerously-load-development-channels` enables channels that are not on the approved allowlist so you can work on them locally, but it prompts for confirmation. Because of that prompt it takes effect in interactive sessions, and Claude Code ignores the flag when you run with `-p`.

Launch an interactive session instead and confirm when asked:

```bash
claude --dangerously-load-development-channels server:webhook
```

Two entry formats are accepted: `server:<name>`, as shown above, and `plugin:<name>@<marketplace>`. The flag is meant for local development.